**Is it always a 403 when a limited sandbox call is rejected?**

*My error handler in a Managed Agents sandbox script checks for 403 only, since that's the one I've seen.*

No, that check is too narrow. A Claude API call on the list of calls that fail from `limited`-networking cloud sandboxes returns a 400, 403, or 404 error. The 403 is the best-known case: a Messages API call with a key from your company's second Claude organization gets it, with the message `Access restricted by network policy. Contact IT Administrator.` Other listed calls can return other messages, so consider all three statuses and match the message to its call. This applies to Claude Managed Agents (beta), and the fix is to move the affected call out of the sandbox.